A custom Claude Code subagent normally starts with the same CLAUDE.md hierarchy as the main conversation, but you can drop the user, project, and local files for one agent. Managed policy files still load in that case, with one exception: a definition supplied through managed settings gets none at all. The switch goes in the subagent's frontmatter or its `--agents` JSON, and it is written `omitClaudeMd: true`.